**Which files saved into a project get checked?**

*Stuff lands in our Claude projects from people, from Claude Code, and from Claude's code environment. What reaches our security server?*

For file checks, a beta Inference hooks feature for Claude Enterprise, these project saves are covered:

* Project documents that a member saves.
* Project documents that Claude Code or Cowork on a member's computer writes while signed in with that member's account.
* Files, such as a spreadsheet, that Claude saves to a project from the environment where it runs code.

Project documents that Claude writes in that code-running environment aren't included. The new version of projects is a separate case: it isn't checked, or isn't always checked.